A fresh subshell per call is a deliberate simplification in Anthropic's Python orchestration mode example for the Claude API (`claude-opus-5-6`). For clarity, each request to the bash tool starts a new shell through `subprocess.run`. That departs from the contract of `bash_20250124`, the Anthropic-defined bash tool, which describes a persistent session. A production agent should put a long-lived shell behind the tool so that working directory, environment and the `restart` action behave as documented.